A newly hired analyst wants to model returns on a possible acquisition but has not yet gathered the deal numbers, and wonders whether she must supply them up front. With the `/returns` command from the private-equity plugin in Anthropic's anthropics/financial-services GitHub repository, she can start either way. The command, which builds IRR/MOIC (internal rate of return and multiple on invested capital) sensitivity tables, gives Claude this instruction:

```
If deal parameters are provided, use them. Otherwise ask the user for entry EBITDA, valuation, and financing assumptions.
```

When she includes deal parameters after `/returns`, Claude is told to work from them. When she leaves them out, Claude is told to ask her for three inputs: entry EBITDA (earnings before interest, taxes, depreciation and amortization), valuation, and financing assumptions.